Sending a message first and connecting afterward means the stream misses whatever the session emitted in between, since Claude Managed Agents streams carry nothing from before the moment of attachment. The safe order is stream first, then send. In the assistant-ui × Claude Managed Agents quickstart, one connection to `/api/sessions/[id]/stream` is established ahead of the posted message and stays open from turn to turn, including while a tool approval is pending. The code responsible for holding that order is `session-controller.ts`.